**Aren't `meeting:write:admin` and `meeting:write:meeting:admin` just the old and new spelling of the same Zoom permission?**

No, they grant different amounts of access. The Zoom plugin's OAuth scopes-architecture guide, partner-built and published in Anthropic's knowledge-work-plugins repository, describes `meeting:write:admin` as a broad classic scope that includes create, update, delete, settings and more. The granular scope `meeting:write:meeting:admin`, in Zoom's newer four-part format, only allows creating and updating meetings.

```javascript
// ❌ Classic (broad)
scope: "meeting:write:admin" // Includes create, update, delete, settings, etc.

// ✅ Granular (specific)
scope: "meeting:write:meeting:admin" // Only create/update meetings
```

For specific operations the guide recommends the granular form. Deleting meetings has its own granular scope, `meeting:delete:meeting:admin`, and updating settings uses `meeting:write:settings:admin`.